A freelance video editor named Tomás wonders whether he can save a step by asking the video model to draw the on-screen words while it creates the clip.

The quickdesign skill in the anthropics/claude-plugins-community repository rules this out for Seedance, which the QuickDesign CLI offers as Seedance 2.0. It tells Claude never to let Seedance burn captions through the prompt. According to the skill, Seedance's prompt-derived subtitles hallucinate: they show partial sentences, paraphrased words and wrong timing. The dedicated subtitle endpoint instead runs real ASR (automatic speech recognition) on the generated audio.

The skill has Claude put the line `No subtitles, no captions, no on-screen text overlays` in every Seedance prompt and add the captions afterwards:

```bash
quickdesign video subtitle ./final.mp4 -o ./final-subbed.mp4 --wait
```